**Claude is smart and Agent Skills are supposed to be concise, so I just state the goal of a complex job and let it work out the order. Anything wrong with that?**

For complex operations, yes. An Agent Skill should lay them out as clear, sequential steps in its instructions, because clear steps prevent Claude from skipping critical validation. Take filling a PDF form: written as a workflow, it becomes analyze the form, create the field mapping, validate the mapping, fill the form and verify the output. Validation and verification each hold their own numbered position, and the validation step can add "Fix any validation errors before continuing." Conciseness still applies to background that Claude already has, so trim the explanations and keep the ordered steps.